**I stamp each system prompt with a fresh UUID for tracing. Could that be why cache reads stay at zero?**

Yes. Claude API prompt caching is a prefix match, so one changed byte invalidates everything after it, and a new UUID in the system prompt alters the prefix on every call. This is called a silent invalidator. The symptom in Python is `response.usage.cache_read_input_tokens` staying at zero across repeated requests whose prefix should be identical.

Take the UUID out of the system prompt, then audit for the other usual causes: a `datetime.now()` timestamp in the system prompt, unsorted `json.dumps()` output, and a tool set that varies between requests.